**Worked example: checking /code-review after a missed bug**

Suppose a developer finds a bug that went through review unnoticed and wants to know how well /code-review, the code review command in Claude Code, does on this particular codebase. Anthropic gives exactly this situation, a bug slipping through review, as an example of when to reach for /eval-builder. The command was announced in beta in Claude Code on December 14, 2026, as a way to see which past bugs /code-review would have caught so that its rules can be tuned.

The developer begins at the root of the repository and runs:

```
/eval-builder
```

With the command's help, the developer collects earlier pull requests whose bugs were fixed afterward, and /eval-builder reviews each one with /code-review as it was at merge time. This run is the eval. The terminal screenshot in Anthropic's announcement shows one kind of result: a Recall line reading 3 of 4 findings caught.

If the developer saw that same figure, one known bug would have gone uncaught. The next move is to open REVIEW.md and add a rule aimed at that missed bug. The developer then runs the eval again and compares the new report with the first. If the previously missed bug is now caught, the rule helped. If it is still missed, the rerun shows that the rule did not solve the problem.